**Models API: model details on request**

The Models API, part of the Claude API, can be queried from code to learn a Claude model's limits and capabilities. Its reference page, at https://platform.claude.com/docs/en/api/models/list, shows how to make that query. For a model such as Claude Opus 5.6 (`claude-opus-5-6`), this gives a program its own route to the model's details, alongside the specification tables that a person reads on the Claude Platform site.